**Q: Anthropic Go SDK with OpenTelemetry: can I attach a conversation ID to just one Messages call, or do I need a new client for each conversation?**

One client is enough. The conversation ID is available as a request option, meaning an option passed to a single SDK call after its parameters. Add `option.WithOpenTelemetryConversationID` to `client.Messages.New`:

```go
message, err := client.Messages.New(ctx, params, option.WithOpenTelemetryConversationID("conv_42"))
```

The string `"conv_42"` is the conversation ID for this call, `params` holds your usual Messages request parameters, and `ctx` is the Go context. Because the option travels with the call, another request on the same client can pass a different ID.